Every update to an agent proxy rule, which decides how a session's matching outbound requests are handled, raises the rule's version by one. The Claude Compliance API reports the resulting number as `version` on the `ccr_agent_proxy_rule_updated` activity from `GET /v1/compliance/activities`. The same record shows whether the updated rule is narrowed by request path: the number of prefix or regular expression patterns is given in `path_pattern_count`, where 0 describes a rule that applies to all paths.